**Getting the screen moving sooner in a live demo**

Visitors at a trade-show booth watch an agent configure furniture in a web catalog. The screen sits still until each response from Claude Opus 5.6 has finished, and the developer wants actions to begin earlier.

The tool runner, the SDK helper that runs the agentic loop for the beta browser and computer toolsets, has a setting for this. Turn on streaming together with `run_tools_eagerly=True` in Python or `runToolsEagerly: true` in TypeScript, and a tool call can start before the response ends.

```python
runner = client.beta.messages.tool_runner(
    model="claude-opus-5-6",
    max_tokens=1024,
    tools=[browser],
    messages=[{"role": "user", "content": "Open the sofa page on example.com."}],
    stream=True,
    run_tools_eagerly=True,
)
for stream in runner:
    print(stream.get_final_message())
```

In this code `browser` is the developer's browser toolset instance. The TypeScript pair is `stream: true` and `runToolsEagerly: true`. Calls on one toolset still run one at a time.